**`allowedEgressHosts` for user-added marketplaces in Claude Desktop on 3P**

`allowedEgressHosts` applies inside the sandbox of Claude's virtual machine, where Claude Desktop on third-party (3P) fetches a marketplace added outside **Code** and its plugins. On a device that runs the virtual machine for tasks or for Chat's advanced file analysis, the key needs the marketplace's host, such as `github.com`, and any host serving plugin files or npm packages, such as `registry.npmjs.org`. Claude's web fetch and shell commands can reach those hosts too. On a host that many organizations share, a command can send data to an account outside the organization.